**The September 2026 model for Project Glasswing**

Project Glasswing participants received a new model on September 1, 2026. Using it means accepting data retention of 30 days, since zero data retention is unavailable for it unless Anthropic has expressly authorized an exception. A participant selects it in requests with the ID `claude-mythos-5-1`, and its name is Claude Mythos 5.1.